**Reference card: Voyage AI embeddings from the shell**

Voyage AI by MongoDB is a third-party embeddings provider, and its models answer HTTP requests through the Atlas Embedding and Reranking API. The credential is a model API key created in MongoDB Atlas.

**Store the key once**

```bash
export VOYAGE_API_KEY="<your model API key>"
```

The variable is there for convenience. Shell commands refer to it as `$VOYAGE_API_KEY`, and `voyageai.Client()` in the Python package reads it automatically. Python code may pass `api_key="<your model API key>"` to the client instead.

**Send texts**

```bash
curl https://ai.mongodb.com/v1/embeddings \
  -H "Content-Type: application/json" \
  -H "Authorization: Bearer $VOYAGE_API_KEY" \
  -d '{
    "input": ["Sample text 1", "Sample text 2"],
    "model": "voyage-4",
    "input_type": "document"
  }'
```

The key travels as a bearer token in the `Authorization` header.

**Check the host**

`ai.mongodb.com` serves Atlas model API keys with one exception. A key that is scoped to a geography uses that geography's endpoint.

**Find things in the JSON reply**

| Looking for | Location |
| --- | --- |
| Kind of response | Top-level `object`, with the value `"list"` |
| All results | `data`, an array with an item for each input |
| Kind of item | `object` inside the item, with the value `"embedding"` |
| The vector | `embedding`, an array of floats |
| The matching input | `index`, which is 0 for the first text and 1 for the second |
| Model name | `model` |
| Tokens used | `usage.total_tokens` |

A single reply carries both the vectors and the token usage. The complete request and response reference is "Create text embeddings" in the Atlas Embedding and Reranking API documentation.